An aging codebase produces the statistical outputs for several studies, and the biostatistics programmer who inherited it has been asked to restructure it. The code is under version control, and he spends his day in a terminal and an editor.

Claude Code is the Claude product for his situation. It is Anthropic's command-line interface for software engineering teams, and it runs in the terminal and the IDE (integrated development environment) for agentic software engineering inside a repository. In life sciences, Anthropic's Claude Science product guide says that it supports scientific computing, biostatistics programming and platform groups that build and maintain production pipelines and internal tools under version control. The guide's example task for Claude Code is to migrate or refactor large codebases, which describes his assignment.